# An annotated `values.yaml` for the MCP tunnel chart

This excerpt configures the Claude Enterprise MCP tunnel stack on Helm. The notes explain each line.

```yaml
gateway:
  drainSeconds: 120
  config:
    log_level: warn
    routes:
      tickets: https://10.20.0.15:8443
    upstream:
      tls:
        ca_file: /etc/tickets-ca/bundle.pem
```

**`gateway.config`.** On Helm, all settings for `mcp-proxy`, the stack's proxy to your MCP servers, are indented under this key. They do not configure a forward proxy. A dotted name such as `upstream.tls.ca_file` stands for the nesting shown above. If you add `allowed_ips` later, merge it into this `upstream` block and do not open a second one.

**`log_level`.** The accepted values are `debug`, `info`, `warn` and `error`. Removing the line returns the proxy to `info`.

**`ca_file`.** The `tickets` route uses `https://`, so the proxy needs a way to verify it. This field has no default and gives the path of a CA bundle, which must be mounted in the proxy's container; the path here is an example. On Helm, `gateway.extraVolumes` and `gateway.extraVolumeMounts` perform the mount. The alternative is `upstream.tls.include_system_cas: true`, which trusts public CAs and any CA that you added to the image. That option defaults to `false`.

**`drainSeconds`.** A tunnel client that is stopping gives its open calls this long to end. The excerpt doubles the 60-second default, and the value cannot exceed 300.

**Not shown: scheduling.** If the pods must run on tainted nodes, set the chart's `tolerations` value. Add `nodeSelector` as well to keep them on those nodes.